**`order_by=updated_at` with time filters on Claude Academy enrollments**

`order_by=updated_at` is required whenever an Admin API request for Claude Academy enrollments uses an `updated_at` filter. `updated_at[gte]` or `updated_at[gt]` gives the time to read from, and `updated_at[lte]` or `updated_at[lt]` gives the time to read to. Each value must include a time zone. The two start filters can also return enrollments whose last change came slightly before the given time.

```
GET /v1/organizations/academy/enrollments?order_by=updated_at&updated_at[gte]=2026-10-08T18:04:10Z
```